The implementation considerations for prompts in the Model Context Protocol (MCP), version 2026-07-28, are three recommendations at SHOULD strength for software that serves or consumes prompt templates. Servers SHOULD validate prompt arguments before processing them. Clients SHOULD handle pagination for large prompt lists. Both servers and clients SHOULD respect capability negotiation.